Auto-discovery is how Claude Code finds the skills in a plugin. As described by the skill-development skill in Anthropic's plugin-dev plugin, Claude Code scans the `skills/` directory and finds the subdirectories that contain `SKILL.md`. Loading then happens at three levels: the skill metadata (name + description) is always loaded, the SKILL.md body is loaded when the skill triggers, and references and examples are loaded when needed.